# Troubleshooting: Claude Code remote control is unavailable to an Enterprise member

**Symptom.** A member of a Claude Enterprise plan organization cannot use Claude Code remote control, the capability for controlling Claude Code sessions that run on their own computer from claude.ai/code or Claude Mobile. An administrator believes the member's custom role grants it.

**Check the member's role.** Custom roles, the permission sets an Enterprise organization defines for its members, take effect only for members whose role is "Custom." A person with the User, Admin, or Owner role receives permissions from that role instead, so the custom role is not what decides their access.

**Check the cloud sessions capability.** Remote control requires Claude Code cloud sessions, the capability to run Claude Code sessions in the cloud. With cloud sessions off, remote control is unavailable too, even though the controlled session runs locally. A second clue points to the same cause: members without cloud sessions also can't start fixes in Claude Security.

**Check the organization-level setting.** An Owner or Primary Owner can switch a feature on or off for the whole organization. That toggle is the main switch, and no custom role can grant a feature that is disabled there.

**Walk the remaining levels.** Feature access passes through four levels, and the most restrictive one wins:

1. Platform-level overrides that Anthropic applies under the contract
2. The organization-level setting
3. Custom role permissions
4. The member's own user-level setting

A block at any one of these is enough to remove the feature, so a correct custom role rules out only the third level.